**Q: If the wording of an AI law is unclear, is the reg-gap-analysis skill supposed to admit that instead of giving a confident reading?**

Yes. The skill, from the ai-governance-legal plugin in Anthropic's anthropics/claude-for-legal repository, instructs Claude: "When a regulation is genuinely ambiguous, say so." It adds that uncertainty should not be papered over. The reason it gives is that "legal teams need to know when they're on solid ground versus when they're making a judgment call." The instruction comes right after the skill's own claim that the AI regulatory landscape is moving faster than any other area of law right now.